`earlierNames: true` in the server values file means that commands for self-hosted Claude Managed Agents on Kubernetes must use the object names from a first install of 0.15.0 or earlier:

| Object | Current name | Earlier name |
| --- | --- | --- |
| Server's Deployment and Service | `cma-server` | `cma-onprem` |
| Migration Job | `cma-server-migrate` | `cma-onprem-migrate` |
| Each environment's Job | `cma-server-environment-<name>` | `cma-onprem-environment-<name>` |
| Database password Secret | `cma-server-db` | `cma-onprem-db` |
| Inference provider credential Secret | `cma-server-upstream` | `cma-onprem-upstream` |
| Server API key and encryption key Secret | `cma-server-keys` | `cma-onprem-server` |

Only the last row is more than a prefix change.